Consider an application that starts a memory-curation job in Claude Managed Agents, streams events from the session running it, and finally archives the input memory store once the job has completed. Each step carries a different beta header. Archiving the store is a memory store call and uses `agent-memory-2026-07-22`. Streaming session events is a session call and uses `managed-agents-2026-04-01`. Starting the job, which is a dream (research preview), goes to a dream endpoint and needs `dreaming-2026-04-21`.